FullEnrich is a plugin listed in the Claude marketplace. It gives AI agents three capabilities through FullEnrich MCP, where MCP stands for Model Context Protocol: search, enrichment, and export. Search is how an agent finds prospects, and enrichment is how it adds contact details to them. Export writes the results out in either CSV or JSON format.